**Does this history fix change what the model receives?**

That question sorts changes aimed at keeping Claude's earlier reasoning valid on models like Claude Fable 5.2, whose `thinking` blocks are tied to the conversation before them. If only the way the transcript is carried changes, the fix preserves behavior by construction. If the compaction scheme is swapped, thinking is deliberately dropped at a boundary, or Claude is told or trusts something different, results must be confirmed with an eval, test suite or outcome check. Safety fixes go ahead regardless of eval timing. These are the quality rules for preserved-thinking fixes.